Quick Entry, the feature that gives instant access to Claude from anywhere in the system, has a global hotkey in Claude Desktop for Linux. Whether the hotkey works depends on the display environment. It works on X11. On native Wayland, it requires the desktop's GlobalShortcuts portal.